After a pilot project ends, Amara tries to tear down its infrastructure, and Terraform refuses to remove the container that holds her agent's memories.

That refusal comes from `deletion_protection`, a Boolean argument on the `anthropic_beta_memory_store` resource in the Anthropic Terraform provider. It defaults to `true`, which makes Terraform refuse to destroy or replace the memory store, since either action deletes it. The protection is on even though Amara never wrote the argument.

To go ahead, she sets it to `false` and applies that change first, as its own step:

```terraform
resource "anthropic_beta_memory_store" "example_beta_memory_store" {
  name                = "team-runbooks"
  deletion_protection = false
}
```

Once that change has been applied, Terraform will destroy the store. The same order holds when a store needs to be replaced.